Someone who writes `using Anthropic;` and then looks for `AnthropicVertexClient` will not find it there. Platform clients in the Anthropic C# SDK for the Claude API are distributed as separate NuGet packages, each with its own namespace, so the Vertex client needs its package and the `Anthropic.Vertex` namespace. What the plain directive does provide is the set of top-level options and the main client class, `AnthropicClient`.

```csharp
using Anthropic; // AnthropicClient is here; platform clients are not
```